# Forum thread: "Why can't I just pass a model ID string?"

**Question.** I'm using Claude for Foundation Models (the beta Swift package, OS 27 betas). The ID I need isn't among the `ClaudeModel` constants. Can the package work out its settings from the name? I'd also like to run everything at `max` effort.

**Accepted answer.** It won't work them out, and that is deliberate. The package decides which fields to put in a request by reading the model's capabilities, meaning its support for sampling parameters, effort levels, adaptive thinking, structured output and image input. Sending a field the model rejects is a hard error, so a wrong guess would break requests. Built-in constants already hold the right values. For your ID, spell them out:

```swift
let model = ClaudeModel(
  id: "claude-experimental-x",
  capabilities: .init(samplingParams: false, effortLevels: [.low, .high])
)
ClaudeLanguageModel(name: model, auth: auth)
```

On effort, check the model first. The five levels are `low`, `medium`, `high`, `xhigh` and `max`, but a given model may take only some of them, or none. The declaration above lists just `low` and `high`, so `max` isn't available there.

With a model that does accept the level you want, you have three routes:

- **Every request:** set `fixedEffort:`, for example `ClaudeLanguageModel(name: .opus5_5, auth: auth, fixedEffort: .xhigh)`. This takes precedence over any per-request reasoning hint from the framework.
- **One request:** pass a custom reasoning level such as `.custom("max")` or `.custom("xhigh")`. You need the custom form because the framework's named levels end at high.
- **No setting:** the API applies the model's default level, and defaults differ between models.